**Comparing the Two Tool Groups in the Orion Plugin for Claude**

The Orion plugin, listed in the Claude marketplace by Orion Advisor Solutions, lets advisors go from a question to an answer without leaving their conversation with Claude. It does so by connecting Claude to two Orion systems, and its 19 listed tools divide between them by prefix.

| | Orion Connect | Redtail |
|---|---|---|
| What the system is | Orion's portfolio accounting solution | Orion's CRM |
| Tool prefix | `orion_connect_` | `redtail_` |
| Number of tools | Nine | Ten |

The nine Orion Connect tools are these:

```
orion_connect_generate_report_rb3
orion_connect_get_current_value
orion_connect_get_household_address
orion_connect_get_report_parameters
orion_connect_list_household_accounts
orion_connect_list_reports
orion_connect_lookup_account_owner
orion_connect_search_accounts
orion_connect_search_households
```

The ten Redtail tools are these:

```
redtail_add_activity
redtail_add_opportunity
redtail_create_note
redtail_get_activity
redtail_get_contact
redtail_list_activity_reference_data
redtail_list_opportunity_reference_data
redtail_search_activities
redtail_search_contacts
redtail_search_opportunities
```

The names show what each group deals with. On the Orion Connect side, they refer to reports, households, accounts, account owners and current value. On the Redtail side, they refer to activities, opportunities, contacts, notes and reference data.

The verbs in the names overlap only in part. Both groups have tools named with `get`, `list` and `search`. Only the Orion Connect group uses `generate` and `lookup`, each of them once. Only the Redtail group uses `add` and `create`, in `redtail_add_activity`, `redtail_add_opportunity` and `redtail_create_note`.